A Cowork member may find "Allow for all tasks" grayed out in the approval dialog, or be asked again about a write tool previously saved as always allowed, although organization-wide tool policies permit it. On Claude Team and Enterprise plans where Chat and Cowork are separate options, both symptoms follow from **Allow "Always allow" for connector tools** being off. Per-task approval continues for connector tools that make changes until the setting is enabled. Two kinds of task fall outside its reach: scheduled tasks, and tasks running on a member's computer in Automatically approve mode, which skips asking about each step.